# Troubleshooting: something stops or fails after updating to Claude Code 2.1.300

Several changes in Claude Code 2.1.300 (October 14, 2026) made lenient behavior strict. Run `claude --version` to confirm your installed version, then match your symptom below.

**`claude remote-control` exits with an error.** Check the command for `--sandbox` or `--no-sandbox`. Both flags had no effect and were removed, and passing either one became an error. Delete the flag. If you want sandboxed sessions, set `sandbox.enabled` in settings.

**`claude gateway` stops at start and names a key.** The named key is a `desktop:` policy key that Claude Desktop cannot use from a gateway. Earlier versions printed a warning and started anyway; 2.1.300 made the gateway stop.

**Claude Desktop's Code tab now depends on a gateway at launch.** The release made the Code tab apply managed settings when `forceLoginGatewayUrl` named an Anthropic-operated gateway that served the session's hostname. Under that arrangement the gateway must be reachable at start.

**A tool call is denied after a hook edits it.** PreToolUse and PermissionRequest hooks can return `updatedInput`, and 2.1.300 began validating it the same way as Claude's own input. Input that the tool rejected denied the call. Unknown keys were dropped, which explains a key that seems to vanish.

**A background command ends when you exit.** Exit was changed to force-kill any background command still running 1.5 seconds after being asked to stop. Before the change, fullscreen mode could leave such commands running.